Choosing a Claude model for an application that needs JSON matching a schema leaves twenty options. The 5.x and preview IDs are `claude-opus-5-6`, `claude-sonnet-5-6`, `claude-opus-5-5`, `claude-sonnet-5-5`, `claude-haiku-5-5`, `claude-fable-5-2`, `claude-mythos-5-2`, `claude-fable-5-1`, `claude-mythos-5-1`, `claude-fable-5`, `claude-mythos-5`, `claude-opus-5`, `claude-sonnet-5` and `claude-mythos-preview`. The 4.x IDs are `claude-opus-4-8`, `claude-opus-4-7`, `claude-opus-4-6`, `claude-sonnet-4-6`, `claude-opus-4-5-20251101` and `claude-haiku-4-5-20251001`. All of them support Claude structured outputs.